**Adding a service and a few more repositories**

Two requests land on Renee's desk at a publishing house. Editors want the Slack assistant to search the document store, and the web team wants it to see three more code repositories.

Both start from one tab in Claude Tag, which runs Claude in Slack channels for Team and Enterprise plans. At `claude.ai/admin-settings/claude-tag`, the **Claude's connectors** tab under **Claude's access** lists each service Claude connects to, its credentials, and where Claude may use each one.

For the document store, Renee clicks **Add** on that tab and pastes a key created in Claude's own account in that tool. The first credential added for a service from this tab is on in every workspace and channel as soon as it is saved. For the repositories, she opens the **GitHub** page from the same tab and grants them there.